Three questions give a quick way to pick a Model Context Protocol (MCP) primitive. If the need is to extend what Claude can do, use tools. Where the app requires data for its interface or for conversation context, resources are the fit. For predefined workflows that users can run, choose prompts. Treat these answers as high-level guidance to apply to your particular situation.